**How do I get a list of every plugin marketplace in our Claude Enterprise org, including the ones members made for themselves?**

Call `GET /v1/organizations/plugin_marketplaces` in the Plugins API. The response covers both your organization's marketplaces and members' personal marketplaces, ordered by `created_at` descending, so the newest come first. You need an Enterprise Admin API key with the `read:plugins` scope.

Two filters narrow the results: `owner_type`, which takes `organization` or `user`, and `source`. Use `owner_type=user` to see only the personal ones. The `limit` parameter accepts values from 1 to 1,000.

The Plugins API is open only to Claude Enterprise organizations. Claude Platform (Claude Console) organizations and organizations with HIPAA readiness enabled cannot use it.